**Q: Getting "refusing to plan or apply" from the Anthropic Terraform provider. What is it objecting to?**

Your credentials and your organization pin disagree. The pin is the `organization_id` argument, which every provider block must have on the Claude API (the cloud platforms use other arguments). Before any plan or apply, the provider confirms that its credentials belong to that organization, and otherwise stops with:

```text
the configured credentials belong to organization 11111111-..., but the
provider is pinned to organization_id = 00000000-...; refusing to plan or
apply. Use credentials for that organization or update organization_id
```

Either supply credentials from the pinned organization or correct the ID. You can look up the ID in the output of `ant auth status` or on the Organization settings page of the Claude Console.